A complete standard operating procedure (SOP) for employee offboarding, with a flowchart, step-by-step procedures and a RACI matrix showing who is responsible, accountable, consulted and informed, is the example result in the README of Anthropic's Operations plugin. The user supplies a description of the process. More generally, the same workflow records business processes as flowcharts, RACI matrices, SOPs and runbooks. In the plugin, which is kept in anthropics/knowledge-work-plugins, the example is typed as `/process-doc employee offboarding`, and the command itself is `/process-doc`.